A new Claude Code session does not start empty; tool definitions, the system prompt, the `CLAUDE.md` file and other startup material occupy context from the outset. To trim that load, Lydia Hallie's "Maximizing the value of your Claude Code sessions" suggests relocating workflow-specific instructions into skills, since a skill only gets loaded when it is used, leaving `CLAUDE.md` with specific instructions, and disabling MCP servers the session won't need via `/mcp`. Seeing what is there in the first place takes one command in a fresh session: `/context`.